**Storage for Claude Cowork sessions in the cloud**

Sessions in the cloud are Claude Cowork sessions that run on Anthropic's infrastructure instead of on a member's machine. Both the sessions and their files are saved to the member's Claude account. Local sessions, the other place Cowork can run on Team and Enterprise plans, work differently: their conversation history is stored on the user's computer.